A hobbyist writing a Python bot for his board game club wants the smallest working call: send a sentence to Claude and see what comes back.

The Messages API does this, and the `anthropic` Python SDK reaches it through `messages.create`:

```python
import anthropic

message = anthropic.Anthropic().messages.create(
    model="claude-opus-5-6",
    max_tokens=1024,
    messages=[{"role": "user", "content": "Hello, Claude"}],
)
print(message)
```

Three arguments make up this request. `model` holds the ID of the model that answers, here Claude Opus 5.6. `max_tokens` caps the length of the response, here at 1024. `messages` is the conversation, a list in which each entry has a `role` and a `content`.

His greeting is a plain string, which is one of two accepted forms. In a request, a message's `content` can be either a string or an array of blocks, so the same field can also carry structured pieces when the bot needs them.